**So here's a weird one: my benchmark agent researches for ages, then suddenly asks me what the question was. Those rows all score zero. What's going on?**

That pattern points to server-side compaction running with its default prompt. Compaction is the Claude Messages API beta (`compact-2026-01-12`) that replaces a long history with a summary. With no custom instructions, the agent resumes holding a record of what it found but not of what it was asked. The Claude Cookbook's agentic search guide, whose Python harness runs `claude-sonnet-5-5`, reports that on long questions the agent then frequently asks the user to repeat the question, and a benchmark marks that as zero.

Set `instructions` on the `compact_20260112` edit in `context_management`, requiring the summary to restate the original question verbatim and to keep the answer-format instruction.